A self-hosted Claude Managed Agents server may refuse to save an agent because the agent names a domain outside what the server permits. That refusal comes from a conflict with the limits set for every agent through the `web_tools` settings, such as `web_tools.allowed_domains`. For agents saved earlier that now clash with those server-wide web tool limits, fix the agent first and only then begin sessions with it.